`x-amzn-requestid` and `request-id` are the two request ID headers on every Claude Platform on AWS response. The first is the AWS request ID, the primary one: AWS CloudTrail indexes it, and it is the value to use with AWS tooling or AWS support. The second is the Anthropic request ID, a secondary identifier meant for conversations with Anthropic support.